Two services share the agent work at a bicycle-rental company: an older PHP storefront and a new Go dispatcher. An engineer copies the names of the spending-limit fields from one codebase into the other, and nothing matches.

Both services use session budgets, the hard spend ceilings of Claude Managed Agents (beta, header `managed-agents-2026-04-01`), but each SDK spells the fields in its own way:

- The cap, `max_list_cost`, is `maxListCost` in PHP and Java, and `MaxListCost` in Go and C#.
- The running total at public list rates, `list_cost`, is `listCost` in PHP and Java, and `ListCost` in Go and C#.
- The reason a session went idle, `stop_reason`, is `stopReason` in PHP and Java, and `StopReason` in Go and C#.

Go and C# also capitalize the remaining names: `Budget`, `Type`, `Amount` and `Currency`. The dispatcher therefore sets `Budget` at session creation and reads `StopReason` to spot `budget_reached`.